Buffer, the social media tool with a plugin in the Claude Marketplace, has an Ideas board that Claude can save to. A user asks Claude to store an idea there and has it turned into a post later, when the user is ready. The same plugin also lets Claude keep content organized by two means, reusable templates and tags.